**Q: I only approved read-only lead pulls for my Zapier connection. How does Claude make sure nothing riskier got switched on along the way?**

The build-connector skill in Anthropic's small-business plugin runs the same check every time it enables a Zapier action. After `enable_zapier_action`, Claude calls `inspect_zapier_actions` to read back what is actually on, then calls `disable_zapier_action` for everything the scope didn't name. The check is needed because one enable call can switch on more than was requested. The goal is that the shipped action list matches the approved scope exactly, so an owner who approved read-only lead pulls doesn't end up with a live delete action they never heard about.